`user_profile_id` is the workspace field that shows which Claude Platform user profile is attached to a workspace. To find every workspace for a given profile, list your workspaces with the Admin API, which needs admin access, read all pages of the results, and look for the profile's `uprof_` ID in that field. On Claude Platform on AWS, repeat the listing in each AWS account and region that you use.